On call late at night, with only a terminal open, Jonas needs a quick look at which certificates a tunnel has and when they expire. Writing a program is more than the moment allows.

One curl command against the Claude API's List Tunnel Certificates endpoint is enough. He sets `TUNNEL_ID` to the tunnel's `tnl_...` ID and `ANTHROPIC_API_KEY` to his key, then runs:

```bash
curl https://api.anthropic.com/v1/tunnels/$TUNNEL_ID/certificates \
    -H 'anthropic-version: 2026-10-21' \
    -H 'anthropic-beta: mcp-tunnels-2026-06-22' \
    -H "Authorization: Bearer $ANTHROPIC_API_KEY"
```

The double quotes on the last line let the shell expand the key. The JSON reply lists up to 20 non-archived certificates in `data`, newest first, and Jonas checks `expires_at`. The beta header is required, as the Tunnels API is in research preview and may change without a deprecation period.